**The `skills` option and its validation**

The `skills` option of the Claude Agent SDK for TypeScript received stricter validation in version 0.3.221. Two kinds of names are rejected with a clear error: malformed names, meaning those with delimiters or control characters, and wildcard-form names. Enabling every skill has its own value:

```ts
skills: 'all'
```